**Worked Example: A Student Asks About Data Exports in Claude for Education**

A student uses a Claude for Education account to discuss a draft essay and uploads the draft as a file. She asks a classmate, "Who manages this data, and could it end up in an export?" The answer can be worked out in four steps.

**1. Identify who manages the data.** The account and all associated data are managed by the Primary Owner, a role designated by her university's organization.

**2. Check the default settings.** Primary Owner Data Exports are disabled by default on Claude for Education. Two other capabilities share that default: the Audit Log and Thumbs Feedback.

**3. Consider whether the default can change.** It can. The Primary Owner is able to request access to user data through data exports, and does so by asking Anthropic support to enable that access.

**4. Match her activity to what an export may contain.** Data exports may include three kinds of content: conversations with Claude, uploaded files and usage patterns. Her discussion of the essay is a conversation with Claude, and her draft is an uploaded file, so both fall into categories that an export may contain.

**Result.** The Primary Owner manages her data. Exports start out disabled, but if her university's Primary Owner has requested and enabled access, an export may include her conversation and her file. The default alone does not tell her what her own university has done. For that question, as for any other about her Claude for Education plan account, she is encouraged to contact her university's administrator or administrators.